On Monday morning a physiotherapy clinic manager finds three meeting invitations waiting, a supplier asking for half an hour of his time, and a staff review that needs to move. He wonders how much of this Claude could handle.

With Google Calendar connected to Claude through its listing in the Claude marketplace, each of these chores matches a stated ability. Claude can search his calendar for events, so it can locate the staff review, and it can update events, so the review can be moved. For the supplier, Claude can check his availability, find free time slots and create a new event. It can respond to the three invitations. Claude can also help him prepare for the meetings that are on his calendar.